One participant stopped taking the study tablets, another asked to leave the trial, and a third stopped answering calls. A site nurse wanted to know where her protocol dealt with each case. The protocol followed FDA-Clinical-Protocol-Template.md, which is part of the clinical-trial-protocol skill in Anthropic's anthropics/healthcare repository.

Section 7 of that template, Study Intervention Discontinuation and Participant Discontinuation/Withdrawal, has exactly three subsections. 7.1 Discontinuation of Study Intervention matches the person who stopped the tablets, since the study intervention is the drug, biologic or device under test. 7.2 Participant Discontinuation/Withdrawal from the Study matches the person who wants out. 7.3 Lost to Follow-Up matches the person who cannot be reached.

The template gives stopping the intervention and leaving the study separate headings, so she checks 7.1 and 7.2 separately.